Per-agent tokens signed by your own server are what you use when Claude Managed Agents runs self-hosted and an agent needs a signed token. Anthropic's signature isn't involved, because a self-hosted server acts as its own token issuer. The hosted feature that this arrangement replaces is called workload authorization grants, and the Anthropic-signed form of it is unavailable on a self-hosted server.